"Start cleaning up based on how many input tokens we send" is the ticket assigned to a developer on a public library's catalogue search agent. The agent is written in Go and uses the Claude API's beta edit for clearing old tool results. His first draft assigns an `anthropic.BetaInputTokensTriggerParam` straight to the `Trigger` field.

That shape does not match the Anthropic Go SDK. On `BetaClearToolUses20250919EditParam`, `Trigger` is a union: a wrapper struct in which an `Of...` pointer field selects the variant. An input-token trigger goes inside the wrapper under `OfInputTokens`:

```go
Trigger: anthropic.BetaClearToolUses20250919EditTriggerUnionParam{
    OfInputTokens: &anthropic.BetaInputTokensTriggerParam{Value: 30000},
},
```

The inner value is a pointer, so the `&` is needed, and 30000 is an example figure. The request carries the beta `anthropic.AnthropicBetaContextManagement2025_06_27` and goes through `client.Beta.Messages.New`. The neighbouring `Keep` and `ClearAtLeast` fields take no such wrapper.